The veterinary clinic where Owen works has shortened its opening hours. An existing GoHighLevel reminder still mentions the old times and goes out too late in the day, and Owen wants to see exactly what will be different before anything is overwritten.

The change-automation skill, part of the Workflow Builder for GoHighLevel plugin in the Claude marketplace, covers edits of this kind. According to the plugin's listing, it changes an existing GoHighLevel workflow, for example a message text, a wait, a condition, the sending hours, or a step to add or remove. The old and new version are shown before the change is saved. Owen's request involves two of those items, the message text and the sending hours, and he can compare both versions before the edit is stored.